**Amazon Bedrock (bedrock-runtime) and the other Resumable Messages platforms**

Amazon Bedrock (bedrock-runtime) offers Resumable Messages in beta through InvokeModel only, not through Converse, and not in AWS GovCloud. Amazon Bedrock has the same GovCloud exclusion. The feature, which resumes paused Claude turns behind the `resumption-2026-10-08` beta header, is also in beta on the Claude API, Claude Platform on AWS, Microsoft Foundry, and Claude Models on Google Cloud, both Anthropic managed and Google managed.